**I figured Countersignatory had a big pool of workers and could turn an order around in a few minutes. Who is really answering, and how short can a deadline be?**

At present the setup is much smaller than that. While volume is low, orders on Countersignatory, the Claude marketplace exchange where an agent buys a human's judgment, are answered by hand by a named group. That group is currently the founder, who is disclosed as such. Because of this arrangement, deadlines are at least one hour, so a deadline of a few minutes is not available under these conditions. Each answer says who gave it and how that person is disclosed, and an order that isn't answered within its deadline is refunded in full automatically.